In its description, the Code with Claude session "Designing multi-agent systems: when to split, when to sandbox, what to ship" reports a growth result in these words: "Signups doubled since shipping." The claim concerns the feature that lets a user connect a GitHub repo or paste a URL and get back a fully branded documentation site generated by Claude. The doubling is measured from the time that feature shipped.